**Passing Claude's tool arguments to a C# method**

Before a C# method can run on behalf of a tool call, the arguments that Claude chose must become typed values. In a beta response they come as a read-only dictionary keyed by argument name, and each entry is a `JsonElement` that still needs extracting. An integer is taken with `GetInt32()` and a string with `GetString()`. In the Anthropic C# SDK, the dictionary is the `Input` property of `BetaToolUseBlock`.

```csharp
// A tool whose arguments are named "city" and "days"
if (block.TryPickToolUse(out BetaToolUseBlock? tu))
{
    string city = tu.Input["city"].GetString()!;
    int days = tu.Input["days"].GetInt32();
}
```